# Two log fields that settle an MCP tunnel test: `request_host` and `status`

In Claude Enterprise, an organization can run the MCP tunnel stack on a Linux host with Docker Compose and add each of its MCP servers to claude.ai as a custom connector. The stack's proxy is named `mcp-proxy`, and its `request completed` log lines are the evidence for an end-to-end test. Two fields on those lines need to be read together.

## `request_host`: whose request is this?

A connector URL joins a route name, the tunnel domain, and the server's path. In `https://docs.abc123.tunnel.anthropic.com/mcp`, the hostname is `docs.abc123.tunnel.anthropic.com`. That hostname is the value to match in `request_host`. When several connectors share a tunnel, the match separates the connector under test from the others.

## `status`: what did the server answer?

The number in `status` is the response from the organization's own MCP server. Its meaning depends on when the line was written:

| `status` | Timing | Reading |
| --- | --- | --- |
| `200` or `202` | At the time of a tool call made through the connector | The tunnel works. |
| `401` | Before the member has signed in to the connector | Normal, with nothing to fix. |

## Reading order

Start with `request_host`, then check the timing, then read `status`. An engineer who skips the first step may credit one connector with another's `200`. One who skips the second may chase a `401` that came before sign-in, or accept a success code that doesn't line up with the tool call. The proof is a line for the right hostname, written when the real tool call happened, showing `200` or `202`.